**Drafting a runbook: what's the step for a stolen Entra token?**

*Our AKS pods reach the Claude API through federation. I want the incident step written down ahead of time, plus anything that narrows the exposure.*

The step is to disable the Anthropic federation rule, the resource that decides which Microsoft Entra tokens can be exchanged for an Anthropic access token.

Ahead of any incident, match the rule tightly on `oid`, the claim that carries the managed identity's object ID. That restricts which identities are able to exchange a token:

```json
"claims": {
  "oid": "9f8e7d6c-1a2b-3c4d-5e6f-...",
  "tid": "<TENANT_ID>"
}
```

Note in the runbook that the issuer's `max_jwt_lifetime_seconds` matters too: a longer accepted lifetime keeps a leaked token exchangeable for longer.